Whatever kind of offering a customer runs in the Anthropic Cyber Defender Program, a security baseline applies to it and to the customer's participation in the program. The baseline depends on the access tier (Defense Access, Red Team Access or Specialized Access) at which the Program Model is made available. It is called the "Cyber Verification Program Security Requirements" and is found in the Cyber Verification Program Addendum. For any other Program Model, Anthropic may supply further security requirements in writing, and the customer has to satisfy those as well.